**I'm new to plugins. Once I have Security Guidance, is there a command I need to type each time I want Claude's code checked?**

No command is needed. The Security Guidance plugin for Claude runs automatically as a pre-tool hook, meaning it acts ahead of the file-editing operations it intercepts: Write, Edit, and MultiEdit. When Claude attempts to write code that contains potentially unsafe patterns, you see a warning before the edit proceeds. The warning carries specific remediation advice. For example, it may suggest `execFileNoThrow()` in place of `child_process.exec()` to prevent shell injection.